**`platform_workspace_member_updated`**

`platform_workspace_member_updated` (object `PlatformWorkspaceMemberUpdated`) records in the Claude Compliance API feed, `GET /v1/compliance/activities`, that a workspace member was updated. It carries `user_id`, the tagged ID of the updated member, along with `workspace_id` and an optional `updates` array. Each item in `updates` has a `type` naming the member field that changed, either `workspace_role` or `unspecified`, plus two strings, `current_value` and `previous_value`.